**A Linked customer refuses service account requests**

A customer can appear as **Linked** while every Claude API request from your service account alone fails with `403 user_profile_not_billable`. One explanation is that your setup allows nothing but that customer's own access token to bill them. Resend with their token. An expired token needs an OAuth refresh beforehand, and a new link is required when the refresh answers `invalid_grant` or you have no refresh token at all. This behavior in Claude Platform linked billing (beta, for billing requests to customer organizations) comes from having turned off the setting called operator-only authentication.